**Who stands behind a browser add-on**

A writer for a newsletter on productivity tools is preparing a short item about an add-on that lets Claude control Brave Browser. Her draft calls it "Brave's official extension for Claude," since the browser's name appears in the title. Before publishing, she wants to check whether the browser's maker is actually behind it.

The add-on is Brave (AppleScript), listed in the Claude marketplace on claude.com, and the listing carries an explicit disclaimer: "This extension is not affiliated with or endorsed by Brave Software, Inc." According to the listing, then, there is neither an affiliation nor an endorsement, even though the extension uses Brave's AppleScript API to control the browser.

She removes the word "official" and describes it as an extension that works with Brave Browser, quoting the listing's disclaimer about Brave Software, Inc.